An aquarium's Python gatekeeper for staff prompts to Claude authenticated Anthropic's calls without trouble for months. Then a new secret was issued, the developer pasted it in correctly, and every check began to fail. The new value contains a `/`; the old one happened to have neither `/` nor `+`.

That points to a URL-safe base64 decoder. For Inference hooks, which only Claude Enterprise organizations can use, the HMAC key is the part of the signing secret after the `whsec_` prefix, decoded with the standard base64 alphabet. A URL-safe decoder yields the wrong bytes whenever `+` or `/` appears, which is most of the time.

```python
try:
    key = base64.b64decode(secret.removeprefix("whsec_"), validate=True)
except ValueError:
    return False
if not key:
    return False
```

An undecodable secret leads to rejection instead of a crash. An empty key is rejected too, because anyone could forge a signature against it.